If an MCP server refuses to report on a long-running call, or Anthropic's attempts to learn the call's state fail again and again, Claude Managed Agents (beta) stops waiting. The call is closed and gets an error result, yet the MCP server is never asked to cancel, so the job might run to completion on its side. This is the failure rule for the status checks that Anthropic's server makes on an MCP Task in a session with async tools.